If your header script for Claude Code prints `Authorization`, `Host`, `x-api-key`, or a header matching `If-*` or `anthropic-*`, Claude Code treats the run as a failure. The same verdict applies to a script that needs more than 30 seconds to finish or that returns a nonzero exit code. These are among the failure conditions for the command configured in `customHeadersHelper`, the setting for generating gateway headers that requires Claude Code v2.1.341 or later.